The Anthropic Partner Academy offers preparation courses for the role-based Claude certifications. Claude Partner Network members can earn four of these credentials: Claude Certified Associate: Foundations, Claude Certified Developer: Foundations, Claude Certified Architect: Foundations, and Claude Certified Architect: Professional. The Academy is where the preparation courses are found, while the exams are delivered through Pearson Professional Assessments.